**When a project arrives in the account without its memory**

A migrated project can reach the user's Claude account with its memory left behind in Claude Enterprise on the computer. With memory migration and **Chat and Cowork unified** on, that is the outcome when the user's memory setting in Claude Enterprise is off at the time of the move. The memory can follow once memory is on for the user, provided they haven't shared or archived the project since, the organization isn't HIPAA-ready, and Claude Desktop is 7.37095.0 or later. It also requires Anthropic to enable the later upload for the organization.